Three places ask for an audience when you connect SPIFFE workloads to the Claude API through Anthropic's Workload Identity Federation. On the token-fetching side, spiffe-helper has `jwt_audience`, and the Workload API's `FetchJWTSVID` call takes an audience when it retrieves a JWT-SVID, the workload's signed JSON Web Token. On Anthropic's side, the federation rule has an `audience` matcher. All three take one fixed value, which is `https://api.anthropic.com`.